**Reading forty files, keeping one summary**

Kwame maintains an old billing codebase and uses a Claude Agent SDK application to answer questions such as "where do we round currency?" Answering takes dozens of file reads, and all that text piles up in the conversation he wants to keep using for the actual fix.

A `research-assistant` subagent solves it. Subagents are separate agent instances with their own conversations, so this one can explore dozens of files without any of that content accumulating in the main conversation. The parent gets a concise summary, not every file the subagent read.

In TypeScript, this entry goes in the `query()` options:

```typescript
agents: {
  "research-assistant": {
    description: "Explores the codebase to answer questions. Use for broad file research.",
    prompt: "You are a research specialist. Report findings concisely.",
    tools: ["Read", "Grep", "Glob"]
  }
}
```

Claude invokes it through the `Agent` tool.